Midway through drafting a protocol, a clinical fellow watches the enrollment calculation break with an error. He worries that the whole session is lost, and also that some number will be written in without his noticing.

Step 4 of the clinical-trial-protocol skill in Anthropic's anthropics/life-sciences repository defines what happens here. If the sample size calculation fails, the skill has Claude show a warning and fall back to a pattern-based approach, taking the enrollment target from similar trials found in Phase 1:

```
Warning: Sample size calculation could not be performed.
Error: [error message]

Falling back to pattern-based approach using similar trials from Phase 1.
⚠️  IMPORTANT: Sample size requires biostatistician review and validation.

Proceeding with protocol generation using enrollment target from similar trials.
```

Protocol generation continues, and the fellow should take the fallback figure to a biostatistician.